A systems administrator at a manufacturing company is asked to review a search tool before staff start using it with Claude. His concern is whether an employee asking a question could pull up meetings or files that the employee's current access does not cover, and whether administrators get any controls.

The Claude Marketplace listing for Zoom Agentic Search describes it as "Permission-aware by design." Specifically, it states that retrieval, the step where the product fetches material to answer a question, respects the user's existing permissions, and that it comes with admin controls. So by the listing's account, what an employee gets back follows the access they already hold, and the administrator has controls available for the product.